A helper that keeps only `text` and `tool_use` content when it saves an assistant turn doesn't fit Claude Opus 5.6, and neither does one that sorts blocks into a new order. Whatever the model returned as thinking has to be resent where it originally stood, even if it is empty. Some of those blocks hold text from between tool calls; these are called progress updates, they have the type `thinking`, and they are covered by the same rule.